Lena built a focus timer as a Claude Code mod. Her test fails, and the output shows `no implementation for clock.now`. She wonders whether every call her mod makes needs a hand-written fake answer.

Not all of them do. In a test run with `claude plugin test`, calls to `$.ui.invalidate`, `$.state`, and `$.session.append` need no stub (a function that answers in Claude Code's place). Calls to `$.clock` need the test kit's ready-made mock, or the mod's `$.clock.now()` fails with the error she saw. She adds one line at the top of the test body, passing the test's `on` argument:

```typescript
const clock = mock.clock(on)
```

It returns a mock clock that the test advances, so a timer test doesn't wait. Lena should also review the tests that already pass: a passing test can hide a `no implementation for` error, and each call that fails with it needs a stub.